An old forwarded email sits in the inbox of the developer behind a veterinary appointment assistant built on Claude. It lists an account that supposedly needs permission to use the clinic group's Google Cloud encryption key, and copying from it would be quick.

That email is the wrong place to get the address. When a Google Cloud KMS key is set up as a customer-managed encryption key (CMEK) for Claude, access goes to one published Anthropic service account, and an address that arrives by email or chat must never stand in for it:

```text
anthropic-cmek-client-us@gcp-anthropic-cmek-clients.iam.gserviceaccount.com
```

The developer grants this account two roles on the key itself. One is `roles/cloudkms.cryptoKeyEncrypterDecrypter`, shown in the Google Cloud console as Cloud KMS CryptoKey Encrypter/Decrypter. The other is `roles/cloudkms.viewer`, shown as Cloud KMS Viewer.